Kofi's deployment jobs already receive a signed identity token (a JWT) from an OpenID Connect (OIDC) provider. He wants those jobs to use that identity to reach the Claude API, in staging on some runs and in production on others.

A Claude API federation rule, object type `federation_rule`, fits this. It is an authorization rule binding an external OIDC identity to Anthropic. During token exchange, the rule evaluates its match conditions against the verified JWT and mints an OAuth access token for the resolved target, such as a service account.

Each minted token is scoped to a single workspace where the rule is enabled. If Kofi enables one rule for both his staging and production workspaces, the token does not cover both. His job, as the caller, chooses which workspace it wants at exchange time.